**Q: I assumed the base config in anthropics/commerce-agents has a single model setting that covers everything the agent does. Is that so?**

It has two. `BaseAgentConfig`, in `commerce_common/config.py` of Anthropic's anthropics/commerce-agents, splits the work between these fields:

- `model` runs the turn loop, in which the model reads the cached prompt, calls tools, and ends with text plus presentation calls.
- `memory_model` runs the post-turn extraction.

Merchant agents have a third field, `analysis_model` on `MerchantAgentConfig`, which runs the delegate (the second model call). The commerce-architecture skill of the commerce-builder plugin says to choose the values for these fields with your own evals.